Data handling eligibility on Claude Platform's search results feature comes with a stated endpoint scope. The feature, built on `search_result` blocks of your own citable text, qualifies for HIPAA readiness and for zero data retention, the latter subject to restrictions for Covered Models. Search results can also be used in Managed Agents on some platforms, yet just one applicable endpoint is listed for both eligibilities: `/v1/messages` with `search_results` source.